**What a computer tool hands back to the model**

Most tools in a computer toolset driver (`BetaAbstractComputerToolset20260801`, beta, Anthropic TypeScript SDK) have little to report: they may return nothing at all, or a single line of text for the model to read. Three tools are different. `cursor_position` must give back a `BetaComputerCursorPositionResult`, and the two image tools, `screenshot` and `zoom`, produce an object like the one below from the driver's own backend, typed `BetaScreenshotResult`.

```ts
return { data: await this.backend.pngBase64() };
```